**Glossary: the version terms a C# developer meets on Claude Platform**

**`Anthropic` package.** The NuGet name under which Anthropic publishes its C# SDK, the library that gives C# applications access to the Claude API. Its listing is at https://www.nuget.org/packages/Anthropic. From version 10 onward this name is the official Anthropic SDK. Versions 3.X and below under the same name were the community-built tryAGI client, which has moved to `tryAGI.Anthropic`.

**SDK version.** The release number of the `Anthropic` package, such as 13.0.0. Its three parts are called major, minor and patch, and the first of them matters most for the entries below.

**API version.** An identifier, such as `2026-10-21`, for a version of the Claude API itself. It is a separate thing from the SDK version. No request goes out without one: any call that reaches the Claude API uses some API version, and a call made with `client.Messages.Create` in the C# SDK is no exception.

**Major version.** The leading number of the SDK version, 13 in 13.0.0. In the Anthropic C# SDK it links the two kinds of version together. Whichever API version was current on the release of a given major version is the one that requests from that major version use. Knowing the major version that a project references is therefore how a developer works out which API version the application calls.

**13.0.0.** The release of the `Anthropic` package in which the C# SDK began using API version `2026-10-21`. It is the first release to do so, which means that a project on a lower major version is not on `2026-10-21`.

**`2026-10-21`.** The Claude API version that arrived in the C# SDK with 13.0.0.